`auth.claude.com` recognizes your product through a registration that sits in your own Claude organization, the account that your company has with Anthropic. That registration holds the client ID, along with the name, logo, homepage, and redirect URIs. Claude Platform OAuth, currently a beta service, calls it an OAuth app: the term means the registered identity of your product.